The `has_more` boolean is not exclusive to the `after_id`/`before_id` pagination used by Message Batches, Models and several Admin API endpoints. Some Claude API endpoints that use the `page` cursor scheme, the one most Claude Managed Agents (beta) lists follow, return it next to `next_page` as well. Others in that scheme do not. Since the set of fields differs from one endpoint to another, an endpoint's reference page is the place to confirm exactly what it returns.